Lena tracks tool adoption at a publishing company and sees that the Claude Code metrics in Claude Console show no activity from editors who chat in Claude Desktop every day. The company runs Claude Desktop on 3P with the Claude API as its inference provider.

A telemetry variable is a likely cause. In Claude Desktop 20.24353.0 or later, after the app has obtained the organization's Claude Code server-managed settings from Anthropic, new tasks and chats in the Claude tab follow some of the variables in `env` that reduce Claude Code's telemetry to Anthropic. One example is `DISABLE_TELEMETRY` set to `1`: with it, Claude Code metrics in Claude Console omit those tasks and chats. Lena should ask whoever maintains the server-managed settings whether `env` contains that variable. Permission rules and hooks in the same settings don't apply to tasks and chats.